An integration test for a wedding seating planner cancels the agent mid-task and waits to see the cancellation echoed back. It passes in most runs, but it times out whenever the session has already paused because it reached its budget.

In Claude Managed Agents the cancellation is a `user.interrupt` event, sent like this with the TypeScript SDK:

```ts
await client.beta.sessions.events.send(session.id, {
  events: [{ type: 'user.interrupt' }],
})
```

Normally the interrupt shows up on the session stream in two stages: first queued, with `processed_at` set to `null`, and later processed, with a timestamp in that field. A session paused at its budget is the exception. The interrupt is accepted and ignored, and it never appears on the stream at all. The test, and the planner's real cancel logic, should not wait for an echo in that state.